**The data extraction pipeline for legal summarization with Claude**

A data extraction pipeline converts incoming legal documents into text that Claude can summarize. For a production system on the Claude API, the pipeline must be able to convert all of the file formats that the system expects to receive. Real-world documents might come as PDFs, Word documents or text files, among other formats. Extracting text from PDFs alone is enough only when PDFs are the sole format expected.